**Auditing leftover options on a computer use tool entry**

After changing the `type` of a Claude computer use entry, look over whatever options remain beside it. Anything that client toolset entries do not support must come out. One option is relocated instead of deleted: it leaves the top level of the entry and is set within `configs`, identically for all member tools that are enabled. Giving one enabled member a different value from another breaks the rule. The option in question is `defer_loading`, and this placement applies to `computer_toolset_20260801`, the successor to the beta `computer_20251124` and `computer_20250124` versions.